When an agent has saved a note that should no longer carry into later sessions, your application can remove it from the Claude Managed Agents memory store (public beta, header `agent-memory-2026-07-22`) without going through a session. You need two identifiers: the ID of the text file, which starts with `mem_`, and the ID of the store holding it, which starts with `memstore_`. The file's path is not the address for this operation. The Python SDK method is `client.beta.memory_stores.memories.delete`:

```python
mem = client.beta.memory_stores.memories.retrieve(memory_id, memory_store_id=store.id)
client.beta.memory_stores.memories.delete(mem.id, memory_store_id=store.id)
```